An author preparing a solutions booklet is asked about a statement with three variables. He proved it for any number of variables, and the page is now thick with subscripts. Should he keep the broad version? The math-olympiad skill, found in Anthropic's claude-plugins-official GitHub repository, addresses the case in its presentation guide as "unnecessary generality": proving a result for all $n$ when the problem asks about $n=3$ and the general case adds no insight, only indices. The condition matters. The guide objects when the wider proof brings notation without understanding. If the author's general argument reveals nothing that the three-variable version hides, it fits the description, and the skill's presentation agent is meant to flag and fix it.